**Will an API-deleted chat show up with `deleted_at`?**

*When users delete chats in claude.ai, I still see them listed with `deleted_at`. I assume calling Delete chat in the Compliance API behaves the same?*

It doesn't. A chat removed with Delete chat stops appearing in list responses, and it cannot be restored. The call permanently deletes the chat, its messages, and any files attached to those messages.

For a chat in the unified Claude experience, the call reaches further and deletes the sessions in the cloud that were started for that chat. It stops one level down: sessions that those sessions started are not deleted. Other content can remain too, such as code artifacts that Claude created in the chat.

The endpoint is for Claude Enterprise organizations and needs the `delete:compliance_user_data` scope.